One algorithm signs the ID tokens of any particular app that uses signing in with Claude, a beta feature. The default is ES256, and RS256 applies after a switch in the Claude Console. A verifier should therefore allow only the app's configured algorithm, apart from the period of a switch, even though it will see both `ES256` and `RS256` advertised in the discovery document's `id_token_signing_alg_values_supported` field.